**We're moving a customer's Claude API traffic to another workspace. Does their user profile ID need to be reissued?**

Normally not. A user profile, the record that identifies one end customer's traffic to Anthropic, belongs to your whole Claude Platform organization and not to a workspace. Its ID therefore works on requests sent through any workspace in that organization. For the same reason, you shouldn't create a user profile to represent a workspace.

Check one thing about the destination first. The exception to "works in any workspace" is a workspace that has a different user profile attached to it, and you can't replace or remove that attachment.